**If my agent pushes to our repo from a self-hosted Claude Managed Agents session, can it see my Git token?**

I'm new to this and assumed I'd need to put the token somewhere inside the sandbox so that cloning and pushing work.

**Answer:** The token never enters the sandbox. In self-hosted Claude Managed Agents, a session can start with your Git repository already cloned in its sandbox, the environment where the agent works. From there the agent can read your code and push changes. Your self-hosted server sits between the sandbox and the Git host, relays the Git traffic, and adds your access token as that traffic passes through. You supply the token with the repository's HTTPS URL when you create the session.